**Can I leave OAuth on auto-register when I add Google Cloud or Box as managed MCP servers in Claude Desktop?**

No. Google Cloud and Box both need an OAuth client that you, the administrator, register, and they need that client's secret as well. For servers of this kind, register an OAuth client with the redirect URI `http://127.0.0.1:53280/callback` and set the entry's **OAuth** menu to **Bring your own client**. Fill in **Client ID** and **Authorization server**, and supply the secret in **Client secret** or **Client secret helper script**. **Auto-register (dynamic client registration)** is for identity providers that support it, as with the Linear, Notion and Sentry servers.